The `/cold-start-interview` skill of the litigation-legal plugin (anthropics/claude-for-legal) instructs Claude to start writing the plugin config immediately after the opening of the interview. Three headed blocks go in at that point, and a fourth, `## Outputs`, is added carrying the work-product header rule per the CLAUDE.md template:

```
## Role
## Who's using this
## Available integrations
## Outputs
```

The config file is `~/.claude/plugins/config/claude-for-legal/litigation-legal/CLAUDE.md`.